# Decision guide: which stages of a Claude Security attack surface analysis to request

The attack surface analysis in the Claude Security plugin for Claude Code has three stages, run in this order: default attack surface reduction, early reachability audit, configuration interaction audit. You can ask for all of them, or for one or two alone.

**Do you want to know what an attacker reaches early?** Request the early reachability audit. It targets sensitive code that is reachable before login or without the victim doing anything, and returns a ranked inventory that sets apart what must run early from what does so accidentally.

**Are you worried that some mix of settings weakens protection?** Request the configuration interaction audit, which identifies option combinations that silently switch off a security feature, reports the exact options and values, and proposes patch files.

**Do you want unused but reachable code closed off?** Request default attack surface reduction.

**Can you afford the run?** An analysis can take from one to two and a half hours and uses many tokens. It therefore asks for confirmation before doing anything. To answer ahead of time, accept the cost in your request, for example: "run an attack surface analysis; I understand it takes long and uses a lot of tokens".

**Are you in the right directory?** Claude Code has to be open at the repository's root. The analysis covers the whole checkout and declines to start in a subfolder. From the root, type `/claude-security:attack-surface-analysis` or ask in plain words, as in "run an attack surface analysis of this repository".